One question typed into the Python MCP (Model Context Protocol) tutorial client can trigger several rounds of tool use before an answer appears. The model, `claude-haiku-5-5`, sees the conversation, including the new question, and the tool descriptions, and it chooses whether to call tools. Running those calls is the client's job: it goes through the MCP server and returns the results to the model. Another request for tools starts another round, and a natural language reply ends the loop and is shown to the user. The limit on rounds is the constant `MAX_TOOL_TURNS`:

```python
MAX_TOOL_TURNS = 10
```